**Q: Our Claude app reads PDFs and generates SVG charts. For the eval's grading review in `/claude-api build-eval`, is reading the text transcript enough?**

No. When cases carry artifacts, such as input PDFs or images, generated HTML, SVG or plots, or files the model wrote, the reviewer needs to see them before approving the grading method. Nobody can sign off on grades without seeing the raw material behind them. How you surface the artifacts depends on the form of `report.html`. With the full viewer, fill the `attachments` slots so that they render in the Transcripts tab. With the lite report, name the artifact file paths in the handover message so the reviewer can open them directly.